Which dated code execution class fits a Claude API request in C# follows from the feature being built. Neither Agent Skills nor programmatic tool calling requires the beta client, so both requests are sent on the `client.Messages.*` path of the Anthropic C# SDK. A project using programmatic tool calling takes `CodeExecutionTool20260120`. A project using Agent Skills takes the class with the later date, `CodeExecutionTool20260521`.

```csharp
// Programmatic tool calling: CodeExecutionTool20260120
// Agent Skills:              CodeExecutionTool20260521
```